Suppose a shared gateway or caching proxy sits between clients and an MCP server, and the server's resource list contains nothing user-specific. Under the Model Context Protocol 2026-07-28 schema, such an intermediary, or any client, MAY store that `resources/list` response and serve it across different authorization contexts. The server signals this permission, analogous to HTTP `Cache-Control: public`, by setting the `cacheScope` field of `ListResourcesResult` to `"public"`.